After working through a tutorial notebook on sorting text into categories, a product engineer looks at the testing folder and is puzzled. The functions there look familiar, yet none of them sends a request to the model. He suspects something is missing.

Nothing is missing. The classification evaluation in Anthropic's claude-cookbooks repository loads 3 prompts from `prompts.py`, the same prompts used in the notebook `guide.ipynb`. The functions are identical to the notebook's, with one exception: instead of calling the Claude API, they just return the prompt.

The reason is a division of labor with Promptfoo, the tool that runs the evaluation. Promptfoo takes each returned prompt, handles the orchestration of calling the API, and stores the results. So the engineer does not add API calls to `prompts.py`; returning the prompt is the function's whole job.